**I read that self-hosting is an exception to the data handling rules for dreams. Does it cover both ZDR and HIPAA?**

Only ZDR. The two statuses for Claude Managed Agents dreams, the research preview feature that curates an agent's memory from past sessions, are stated separately.

For zero data retention (ZDR), dreams are not eligible, and the single exception is self-hosted Managed Agents under Legacy ZDR. Both parts of that condition matter: the exception names self-hosted deployments and Legacy ZDR together.

For HIPAA, dreams are not eligible, and no exception is listed. That status isn't particular to dreaming; it applies to all Managed Agents sub-features. Keep in mind too that sessions are stateful resources, and their transcripts stay until you delete them.